Before any scenarios or checklists are built for an upcoming earnings report, some basic facts have to be collected: which company and quarter are involved, when the report comes out and whether that is pre-market or after-hours, and what guidance or commentary was given on the previous quarter's call. Consensus figures for revenue, EPS (earnings per share) and key segment metrics are also needed, and Claude is told to get them via web search. These tasks make up the context-gathering step that opens the earnings-preview skill in Anthropic's anthropics/financial-services GitHub repository.